**What is `cma-dispatcher`?**

*I'm new to self-hosted Claude Managed Agents and see this Deployment in our Kubernetes cluster. I guessed it was a single cluster-wide request router.*

It's the dispatcher, and its job is to manage an environment's sandboxes. You reach it through that environment's namespace, for example with `kubectl -n cma logs deployment/cma-dispatcher`, replacing `cma` with the namespace of the environment you care about. One place this matters is an upgrade from 0.16.0 or earlier, which can permanently delete the `/workspace` volumes of sessions that were deleted or lost in a restore. The dispatcher's log names those sessions, so you check it for each environment while the old release is still running.